`BetaToolResultBlockParam`, from `anthropic.types.beta` in the Anthropic Python SDK, is the type of the result you build by hand for a skipped computer action. In a manual computer toolset loop around `client.beta.messages.create()`, later computer actions in a turn must not run after one fails, yet each skipped `tool_use` still needs a result. Below, `uses` holds the turn's computer `tool_use` blocks and `desktop` is your driver instance.

```py
from anthropic.types.beta import BetaToolResultBlockParam

results: list[BetaToolResultBlockParam] = []
for use in uses:
    if results and results[-1].get("is_error"):
        results.append({
            "type": "tool_result", "tool_use_id": use.id, "toolset_name": use.toolset_name, "is_error": True,
            "content": "Not executed: an earlier computer action in this turn failed.",
        })
    else:
        results.append(desktop.tool_result(use))
```